**Detecting misuse without retaining enterprise data**

An enterprise can have sophisticated misuse detected while neither Anthropic nor any cloud provider retains its data, an arrangement known as zero data retention, or ZDR. Anthropic's offering that combines misuse detection with ZDR compatibility is called Enterprise Frontier Safeguards (EFS). Its public beta was announced by Anthropic on November 23, 2026.